**Still need the beta header for `model_context_window_exceeded`? An old config of ours sets it everywhere.**

It depends on the model. The `model_context_window_exceeded` stop reason, which the Claude Messages API uses when a response fills the model's context window, can be returned on Claude 4.5 and later models with no beta header. Only earlier models need one, and for them the header value is `model-context-window-exceeded-2025-08-26`. Calls to a model such as `claude-opus-5-6` therefore don't need that setting to receive the value. Keep it for any requests that go to models older than Claude 4.5 if you want this stop reason enabled there.